**Review checklist: Python conventions in an anthropic-sdk-python pull request**

A reviewer of a change to Anthropic's Python SDK can check the following points, each drawn from the repository's CLAUDE.md.

**Parity and idiom**
- Helper and option names, defaults, telemetry tags, model-visible strings and environment variables try to match the TypeScript and Go SDKs.
- Where matching would conflict with Python idiom, the code follows the idiom, such as a context manager in place of a `close` hook, and the PR says so.
- No code comment carries a note like "matches the Go SDK".

**Builtin or SDK exception**
- An argument of the wrong type raises `TypeError`, as it would in any Python library.
- A value out of range raises `ValueError`, and so do arguments that can't be combined.
- A failure that comes from logic specific to the SDK or the API raises a subclass of `AnthropicError`, the root of the SDK's error hierarchy. This covers a missing extra, a failed token exchange, and credentials, a region or a project that can't be resolved from the arguments, the environment and cloud config.

**Raising and warning**
- Conflicting parameters raise an exception. A warning is not enough, because it is easy to miss.
- A warning appears only on a path that does not also raise.

**Messages**
- Each failed check has its own message.
- The message includes the actual value or type, so whoever reads it can tell which check failed.